Responsibility for reviewing Safety Cases moves to your team once a Claude Platform on AWS workspace is on Enterprise Frontier Safeguards, which is in beta. When the saved change has taken effect, new prompts and responses in that workspace are no longer reviewed by Anthropic's small, specialized team. The cause is the save itself: it makes the Claude Console switch off Anthropic Human Review, which always stays off under this feature.